**The `model` field of prompt hooks**

The `model` field of a prompt hook in Claude Code names the model for that hook. Claude Code 2.1.330, released November 20, 2026, changed the field to accept model aliases, which are short names such as `haiku` or `sonnet`. On that version, the field inside a prompt hook can be written like this:

```json
"model": "haiku"
```